**Guarding a value that a template fills in**

A karaoke app suggests playlists from a Lambda function, and its deployment script assembles the role ARN for the Claude API access rule from variables. The developer worries that a bad substitution could one day produce a pattern broader than intended.

A Workload Identity Federation (WIF) rule, which decides which AWS STS identity tokens can be exchanged for an Anthropic token, can be hardened in two layers.

The first is the role. Set `subject_prefix` to the complete ARN and leave off any trailing `*`, so other roles in the account don't match:

```
subject_prefix: "arn:aws:iam::<account>:role/<role-name>"
```

The second is the account. Add a CEL `condition` that matches the `aws_account` field inside the token's `https://sts.amazonaws.com/` claim. It acts as a second check against a misconfigured prefix, which is the failure that the developer has in mind.